A think-first line in the system prompt makes Claude Sonnet 5.5 more likely to think before answering reasoning tasks that use structured outputs (schema-matching JSON) with adaptive thinking. Put it last:

```text
Think the problem through before you answer.
```

The effect varies by effort level. At `high`, accuracy approaches what `xhigh` achieves, and output tokens grow modestly. At `low` and `medium`, accuracy improves but stays short of the `high` result, and output tokens grow by more.